A scheduler's plan lists a part as `PN-4471-B`, while the MES (manufacturing execution system) export of actual output calls it `4471B`. He wants the two rows compared. The daily-production-report skill in the Claude for Manufacturing plugin tells Claude neither to match them silently nor to refuse. Dropping the row makes output against plan look broken, and joining it without a word applies a fix nobody approved.

A normalization is a rule treating two spellings as one part. Any already approved, in the consolidated dataset or on the plant profile's `### Approved normalizations` list, is used as it stands. Every other match has its variance labelled provisional, with both spellings shown verbatim beside it:

```
4471B → PN-4471-B, format drift
```

Claude asks for a yes on each one. Until the scheduler gives it, the rows stay provisional, in the table and in any total built on them.